**Questions from a new customer success manager about Claude Cowork**

*How does Claude Cowork reach the systems where my account data lives?*
Through connectors, which let Cowork work directly with your systems. You set them up in Cowork under Customize → Connectors.

*Who decides what Cowork can access once a tool is connected?*
You do. Permissions and access stay under your control.

*I'll be following the same account on an ongoing basis. How do my criteria stay with it?*
Create a Cowork project from the account's working folder, the folder on your machine that holds files such as the usage export and the success plan. Your health criteria, your instructions and memory then stay attached.

*A teammate shared a customized `/pipeline-review` skill with me. What's in it?*
`/pipeline-review` is the Sales plugin skill that scores account health. A customized version carries its author's usage thresholds, risk rules and summary format.

*Why use the shared version instead of judging health my own way?*
When every customer success manager (CSM) runs the same customized skill, all of them score health by the same rules. A red, yellow or green rating then has one meaning across the whole book of accounts.

*What is the difference between the project and the shared skill?*
The project is built from one account's folder and keeps the criteria, instructions and memory for tracking that account. The shared skill carries the scoring method from one CSM to the rest of the team.